Two runs, one person and one model: that is the real-model testing reported in the README of Anthropic's single agent loop kit. A twelve-task baseline, along with the audit and the folding of returns into the main agent, came first. A seventeen-task baseline followed, with the `diagnostics` subagent called as a tool. Both used the kit's support-desk example. The records sit in `examples/support-desk/example-run/` as they came out, and each write-up states what its run did not show and what was taken out of it afterwards.